**Worked example: prioritizing a territory with Draup for Sales**

Suppose a B2B seller covers many companies in one industry and has to decide which to approach first. Prioritizing a territory is one of the typical uses in Draup's listing for Draup for Sales, a plugin in the Claude marketplace that answers questions from Draup's proprietary data.

The seller starts with the vertical, meaning the industry as a whole, and asks about its leading priorities and IT spend. The listing's industry-level tools carry the prefix `ecosystem_`, and two of them name these topics: `ecosystem_get_vertical_key_priorities` and `ecosystem_get_vertical_it_spend`.

Next comes a list of candidate companies. Relevant tool names here are `ecosystem_get_vertical_organization_top_employers` and `ecosystem_get_vertical_organization_top_startups`. The direction of workforce change appears in a pair of names, `ecosystem_get_organization_increasing_workforce` and `ecosystem_get_organization_decreasing_workforce`. A seller of services might also ask about outsourcing in the vertical, the topic of `ecosystem_get_vertical_outsourcing_vendors` and `ecosystem_get_vertical_outsourcing_customers`.

With a shortlist in hand, the seller turns to individual companies. The hiring and workforce data in Draup for Sales shows each account's job postings, its headcount trend and the skills it is recruiting. A company hiring for skills related to the seller's product could move up the list.

From there the work passes to the other typical uses that Draup lists: spotting why-now triggers, finding the right decision makers, mapping incumbents before a displacement play, and preparing for a meeting in minutes.